**Starting Claude Science fresh in the Ubuntu home folder**

Getting the now-closed Claude Science app to start under WSL (Windows Subsystem for Linux) when its data folder sits on a Windows drive is possible by leaving that work behind, untouched in its old folder. Pick a location in the Ubuntu home folder. The default is `~/.claude-science`, and any other choice should be a new, empty folder, since files the app didn't create can be deleted by it. Point the app there through the `data_dir` line in `config.toml` or the `--data-dir` option in use. Access ran until December 16, 2026, or January 8, 2027 for Enterprise.